**Scoping work that humans will do**

A team lead pastes in a roadmap and asks Claude Opus 5.6 how long it will take, intending that engineers will build it. The lead should mention the engineers in the request, because the model usually answers as though it will be the one doing the work. Apart from that detail, no prompt changes are required, whether the question concerns a single task or the full plan. These time estimates are rough and should be treated that way.